A unit test in a Go service for a furniture-quoting tool keeps failing. The test adds up what each helper agent cost in a Claude Managed Agents (beta) session and asserts that the sum equals the session's cost, and the two numbers never quite match.

The assertion is the problem. A multiagent session runs several threads, and each thread's own `usage` object carries `list_cost` (consumption priced at public list rates) and `active_seconds`. Go and C# spell these `Usage`, `ListCost` and `ActiveSeconds`. Java and PHP use `listCost` and `activeSeconds`. Thread figures are rounded independently of one another, and they leave out the session's running-time cost. They therefore don't sum exactly to the session's `list_cost`.

The session figure is the authoritative one, so the service should record the session's `ListCost` as the cost of a quote and use thread values only as a breakdown.